For her binding assay, a bench technician wants a near-identical version of each lead protein that should fail to bind. Check A7 of Anthropic's binder-gauntlet skill, binding-dead control mutants, is designed to supply it.

For the top designs, the check proposes 2–3-residue hotspot knockouts or charge reversals at the designed interface and re-predicts the complex with the target. The expected outcome is that confidence and pose collapse. The output is a named binding-dead mutant per lead for the lab.

If she wonders why it does not swap one residue at a time, the skill explains that single-alanine changes rarely move the scores of co-folding predictors. It also says not to present the exercise as a ΔΔG scan, a scan of changes in binding free energy, because that needs Rosetta or FoldX.